`update-status.sh` and `validate-permissions.sh` are two scripts run by command hooks in `enterprise-devops`, the advanced Claude Code plugin example in the plugin-structure skill of Anthropic's plugin-dev plugin. The first, in `hooks/scripts/workflow/`, runs on `PostToolUse` with matcher `"Bash"`, so after Bash tool use, with a timeout of 15. The second, in `hooks/scripts/security/`, runs on `SessionStart` with matcher `".*"` and a timeout of 20.

```json
"command": "bash ${CLAUDE_PLUGIN_ROOT}/hooks/scripts/workflow/update-status.sh",
"timeout": 15
```

```json
"command": "bash ${CLAUDE_PLUGIN_ROOT}/hooks/scripts/security/validate-permissions.sh",
"timeout": 20
```